**Briefing: Zoom usage minutes in the Zoom plugin's general skill**

The Zoom plugin, found at `partner-built/zoom-plugin` in the anthropics/knowledge-work-plugins GitHub repository, is a Claude plugin for planning, building and debugging Zoom integrations. Its general skill includes a use case called "Minutes Calculation for Billing". That guide explains how to track and calculate usage minutes for Video SDK sessions and Meeting SDK meetings, so that a team can project its bill, manage costs and look for savings.

**What is billed.** The guide's billing table gives each SDK its own unit. Video SDK is measured in participant-minutes, meaning each participant's time in the session added together. A 30-minute session with 4 participants therefore comes to 120 participant-minutes. Meeting SDK is measured in host minutes, which follow the meeting's duration and ignore how many people attended.

**Which skills are involved.** Three skills are listed as needed:

- **zoom-rest-api**, for the Reports API
- **webhooks**, for real-time tracking
- **zoom-video-sdk**, for the Session Quality API

**How to measure Video SDK usage.** Method 1 is the Session Quality API. The guide marks it as recommended and describes it as the "Most accurate method using Zoom's built-in analytics." Method 2 is real-time webhook tracking, which records usage as sessions happen by listening for session and participant events.